Everything in the rug store's prototype assistant was split into small instruction files fetched only when needed, even the rule about quoting only real prices. In conversations where that file never loaded, the rule was simply absent.

The shopping agent in Claude for commerce, an open-source blueprint for commerce agents on Claude, divides instructions by how often they are needed. Three kinds of rule go in the system prompt: grounding (stating products, prices, availability, and store terms only from tool results), cart and checkout semantics, and presentation. The agent needs these on most turns, so they are not left to an on-demand skill.

Its five skills, which load on demand, cover search and discovery, purchase research, planning toward a goal, customer care, and memory and personalization. Following that split, the developer moves the pricing rule into the system prompt.